What does it cost to hold a cached prefix open while nobody is talking to Claude Mythos 5.2? Only a cheap cache read per refresh, with no output charge. The application repeats its previous Claude API request in a form that generates nothing, and the read pushes the entry's expiry back. The same billing holds on Claude Mythos 5.1, Claude Fable 5.2 and Claude Fable 5.1. This zero-output request is the prompt cache keep-alive, made by setting `max_tokens: 0` with streaming disabled; structured outputs and Message Batches requests can't use it.